The limited-sandbox restrictions in Claude Managed Agents (beta) come with a date attached: December 14, 2026. Before that day, the Claude API accepts many of the calls that the restrictions cover when they come from cloud sandboxes with `limited` networking. One of them is a Messages API call made with a key that belongs to a Claude organization other than the one running the session. Move affected calls out of the sandbox before December 14, 2026.